Some people highlight text as they read, and one systems programmer does it constantly. Nearly every message he writes to Claude in VS Code picks up whatever stray lines he last highlighted, and he is tired of dismissing them one at a time with the **X** in the prompt box.

The Claude Code extension for VS Code sends selected text automatically by default, and a VS Code setting controls that. He turns off Attach Selection, whose identifier is `claudeCode.attachSelection`, and his selections stop going along with his messages. The setting requires Claude Code v2.1.300 or later, so an older install has to be updated first. It also applies when he runs the Claude Code CLI in VS Code's integrated terminal. The open file's path is governed separately, by `claudeCode.attachOpenFile`.